A real estate analytics startup opens an agent session each time a client orders a neighborhood market report. The session exists to produce that single document. The developer's first version starts it with a chat-style message asking for the report.

For Claude Managed Agents (beta), a session whose job is one deliverable, such as an artifact, a report, a PR or a dataset, should start with `user.define_outcome` instead of `user.message`. That event defines an outcome: a task with a rubric of gradeable criteria, against which a separate grader scores each iteration so the agent can revise.

The first event becomes:

```python
{
    "type": "user.define_outcome",
    "description": "Write a market report for the Riverside neighborhood",
    "rubric": {"type": "text", "content": RUBRIC_MD},
}
```

If no rubric exists yet, a starter rubric can be drafted from the task description and marked for tuning.